**Read-only marking has no effect on Windows hosts or on `~`**

An administrator who marks `~` as read-only for Claude Desktop SSH remote sessions gets no enforcement, because the entry contains the SSH user's `~/.claude` folder. Any entry that equals or includes that folder behaves the same way, and more specific folders should be listed instead. Hosts running Windows get no enforcement either. The setting disregarded in both situations is the `mode` of the `allowedWorkspaceFolders` entry.